A platform team at an insurance broker is writing one wrapper script that edits agent sessions on whichever cloud a department uses. Their newest member, Amara, has started three separate header lists and suspects that much of them is duplicated.

For Managed Agents Update Session, three headers are the same in the examples for `api.anthropic.com`, Claude Platform on AWS and Google Cloud (Anthropic managed):

```bash
-H 'Content-Type: application/json' \
-H 'anthropic-version: 2026-10-21' \
-H 'anthropic-beta: managed-agents-2026-04-01'
```

The first declares a JSON body, the second gives the API version, and the third names the Managed Agents beta. Amara can keep these in one shared block. What stays platform-specific is the URL, the authentication (an Anthropic API key, AWS SigV4 signing with `x-amz-security-token`, or a Google access token) and, on Claude Platform on AWS, the `anthropic-workspace-id` header.